**Q: I got pulled into a meeting halfway through setting up employment-legal. What happens when I run the cold-start command again?**

That depends on the state of `~/.claude/plugins/config/claude-for-legal/employment-legal/CLAUDE.md`, which the `cold-start-interview` skill of the `employment-legal` plugin (anthropics/claude-for-legal) reads first. There are four cases:

- If the file doesn't exist, the interview starts.
- If it contains `<!-- SETUP PAUSED AT: -->`, Claude is told to greet you and offer to resume from that point.
- If it has `[PLACEHOLDER]` markers but no pause comment, the template was never completed, so you are offered a fresh start or a resume from where the placeholders begin.
- If it is populated, with no placeholders and no pause comment, setup is skipped unless you pass `--redo`.